**Q: I'm new to Claude Code. The "Resume this conversation?" dialog offers Resume or Start a new conversation. If I start fresh, do I lose the old one?**

You don't lose it. Run `/resume` at the prompt later to reopen the saved conversation.

Decide by asking whether your next task still needs that conversation. If it does, select **Resume** and keep working in it. If you're switching to work that doesn't need it, select **Start a new conversation**. The dialog's estimate, the share of your 5-hour usage limit that the saved conversation would use, doesn't apply to your first message in the new conversation.

Read the option's wording too. If it says that Claude can look up this conversation, you can still refer to earlier work from the new conversation.